**I always figured Anthropic's software was entirely its own proprietary code, so open source licenses wouldn't come up in the consumer terms. Is that wrong?**

Open source does come up. The update to Anthropic's Consumer Terms of Service that took effect on April 15, 2024 clarified that Anthropic's software may include open source software. The updated terms also described how open source license terms interact with the Consumer Terms of Service.

Anthropic listed this as one of the four key changes in that update. Its summary of the changes noted that the interaction is described in the terms but did not spell out the rules, so read the full updated Terms of Service to see how the open source licenses and Anthropic's terms fit together.